Getting matching write-ups for two companies did not take two samples in Anthropic's market intelligence prompt for Claude. AcmeGiant and AcmeDataCo each received their own XML block with identical structure in the illustrated reply, and both were modeled on one `<competitor>` template about the stand-in "Rival Inc". The prompt tied them to it with the line "Now, analyze AcmeGiant and AcmeDataCo using this format." One example format governed every item named.